During a large cleanup, a telecom's platform team moved many GitHub projects to view-only for Claude in Slack. Their tracker shows fewer changes than expected and displays no "list was shortened" warning.

The tracker checks just one of two flags. In Claude Tag, a change to a Bundle's repositories records `ccr_agent_proxy_profile_updated` in the Activity Feed, with one `github_access_changes` item per affected GitHub organization. Repositories that became read-only are listed by GitHub ID in `read_only_repo_ids_added`, and those that stopped being read-only are in `read_only_repo_ids_removed`.

Each kind of access has its own cut-off flag. `repos_truncated` is `true` when a long list of write access changes was cut, while `read_only_repo_ids_truncated` is `true` when a long list of read-only changes was cut. The tracker should test both and read the Bundle's repository lists when either is set. The Claude Tag API is a beta for Claude Enterprise organizations only.